The LaunchNotes plugin, according to its listing in the Claude plugin marketplace, supports three kinds of work in an AI assistant. Users can draft their announcements, turn feedback into roadmap items, and recap how their launches land. The listing ends this description with the phrase "in your own voice", meaning the voice of the user.